Copying meeting details from a calendar into an email, or account facts from a CRM into a chat, is unnecessary when Claude can reach those apps itself. The feature that allows this is called a connector. Each one opens a tool the team already relies on, so that Claude can both look up information there and act there for the user, with the same access the user's account has.